# Four misreadings of the monthly API credits on Max, Ultra, and Team plans

Anthropic's Max, Ultra, and Team plans include monthly credits for the Claude Platform. These corrections address points that are easy to get wrong.

**"This is the Agent SDK credit announced in June."**
It's a separate offer, and the June credit isn't available. The monthly API credits apply to the Claude API, Claude Managed Agents, and the Claude Agent SDK, and you claim them into a Claude Console organization that you link to your plan.

**"The credits will keep Claude Code going after I reach my limits."**
They won't. Interactive Claude Code sessions fall outside their scope, and so does extra usage after a plan's limits are reached. The credits exist for apps and agents that you build yourself on the Claude Platform.

**"Any Agent SDK or `claude -p` run spends the credits."**
The sign-in method matters. While you are signed in with your Claude plan, both draw down the plan's usage limits and leave the credit balance as it was. To use the credits, run them yourself with an API key from the linked Console organization.

**"I just subscribed, so the offer should be there."**
Seven days on an eligible plan must pass first, and the offer was rolled out in stages over a few days. After the seventh day, confirm that your plan is Max, Ultra, or Team and that you hold a required role: subscriber on Max or Ultra, Owner or Primary Owner on Team, plus Owner, Admin, or Billing in the Console organization. Contact support if you believe you qualify and still see nothing.